**Finance is reviewing our Claude plan and asked which tier our Slack automation depends on. It manages Claude's Slack settings through the Claude Tag API. What do I tell them?**

Tell them that it depends on Claude Enterprise. The Claude Tag API, which reads and changes Claude's settings for Slack channels and workspaces, is available only to Claude Enterprise organizations, so an organization on any other plan can't use it. Add one more point for their review: the API is in beta. Its beta header is `experimental-claude-tag-2026-10-21`, and searching your code for that exact string is a quick way to find the places that rely on the beta.